**Q: Pattern syntax for Claude Tag channel rules? Any cap on how many I can have?**

A channel rule attaches a bundle to Slack channels whose names match a pattern. The pattern is written in lowercase and has two wildcards: `*` matches any run of characters, and `?` matches exactly one character. So `inc-*` matches both `inc-1` and `inc-db-outage`, while `inc-?` matches `inc-1` but not `inc-12`.

Each scope (the **Slack** page or a workspace, for example) holds up to 50 channel rules. Count bundles when you budget for that limit, because a rule with more than one bundle counts once for each bundle. A single pattern carrying three bundles uses three of the 50.